**Zoom Video SDK helper calls throwing errors in React Native for no obvious reason. What to check?**

Three things, according to the React Native troubleshooting guide in the Zoom plugin for Claude, under its entry for helper methods that return errors unexpectedly.

First, confirm the in-session preconditions for the helper calls, meaning the conditions within a session that must hold before a helper is called. Second, re-check the permission state on the mobile OS. Third, map and log the error enums, the named error values you get back, so that you have something concrete to diagnose from. The guide sits in the plugin's `video-sdk` skill in the repository anthropics/knowledge-work-plugins.